**Q: We have one enormous session that's been running for ages, tens of thousands of turns. Does size matter when upgrading self-hosted Claude Managed Agents from 0.16.0?**

It does. A session holding hundreds of megabytes of events can end permanently after an upgrade from 0.16.0 or earlier unless you prepare for it. As a sizing guide, 10,000 turns come to roughly 140 MB, so a session with tens of thousands of turns likely falls in that range.

Take two steps. Increase `limits.max_event_read_bytes` to a value above the size of that session's events, and give the server more memory.